The Agent Battle mineflayer bot, started with `node bot.js` in the anthropics/cwc-workshops repository, recovers its connection without help. If the Minecraft server restarts, the bot reconnects automatically, using a 3-second backoff. An operator who restarts the game server therefore does not have to relaunch the bot for it to rejoin.